A tram maintenance depot supplied its own certificate authority (CA) while connecting Claude to a spare-parts server. Setup rejected it, and the engineer's instinct is to generate a replacement and upload it immediately.

The error, from Claude Enterprise MCP tunnel setup, is `the CA that you supply is not usable`. The rest of that message names the requirement to meet, so read it first to learn whether a new CA is needed at all.

Order matters if it is. A tunnel holds two CAs at most, so an Owner should revoke the refused CA before the new one is added. That revocation has two conditions: meeting the requirement takes a new CA, and no install uses the refused one. Requests fail immediately on any install that still uses a revoked CA.